**We're on Claude Enterprise. Can I block certain models in Claude Code without pushing config files to every laptop?**

Yes, provided your members sign in through claude.ai or the Anthropic API. A Claude Enterprise organization can govern models from its admin settings with nothing to deploy. Organization model restrictions disable individual models, and they're enforced server-side. Organization effort limits cap effort levels per role.

Check how your developers connect before you depend on these controls. Sessions on Amazon Bedrock, Google Cloud's Agent Platform, Microsoft Foundry, or Claude Platform on AWS are out of their reach. For those providers, you need Claude Code managed settings, the organization policy that takes precedence over a developer's local configuration.